The `ICustomizedUIMgrEvent` callbacks in the Zoom Windows Meeting SDK, namely `onVideoContainerDestroyed`, `onShareRenderDestroyed` and `onImmersiveContainerDestroyed`, fire when the SDK destroys containers on its own. The end of a meeting is one such occasion. The partner-built Zoom plugin's Windows Meeting SDK guide attaches a firm warning to them: the app must null out its pointers inside these callbacks, because otherwise it is left holding dangling references to objects that the SDK has destroyed.